`.err // "unknown"` is the `jq` filter that handles `session.error` events in the stream-reading loop of Anthropic's `ant` CLI for Claude Managed Agents (beta). The stream's `--transform` maps `error.message` to `err`, and the filter yields that message, or `unknown` when none is present. This `case` branch prints the result:

```sh
session.error) printf '\n[Error: %s]\n' "$(jq -r '.err // "unknown"' <<<"$event")" ;;
```

The branch contains no `break`. The session may retry after an error, so the loop goes on reading further events.